**Where an `ekey_` ID comes from**

An ID beginning with `ekey_` identifies an encryption key that has been registered with Anthropic. A platform offering Claude on Google Cloud with Enterprise Frontier Safeguards (EFS, beta) keeps this ID for the later call that saves its buckets and keys. Registration comes after the Cloud KMS key is created and the EFS key service has access to it. In the Python SDK, with admin access, the method that returns the ID is `external_keys.create`:

```python
client = anthropic.Anthropic()

key = client.organization.external_keys.create(
    display_name="efs-google-cloud-us",
    provider_config={
        "type": "gcp",
        "key_name": "projects/KEY_PROJECT_ID/locations/LOCATION/keyRings/KEY_RING/cryptoKeys/KEY",
    },
)
key_id = key.id  # starts with ekey_
```